**Q: Before I add it, let me check something. I've got a pile of popups plus a few forms embedded in my pages, and I want to see which ones do best. My understanding is that Poptin's Claude plugin handles both kinds and works from my own Poptin account. Do I have that right?**

You do. Pop Ups & Forms - Poptin, the plugin that Poptin makes for the Claude marketplace, includes a skill named `analyze-poptin-popups-and-forms` for this job. The skill reviews performance and rankings, and it covers embedded forms as well as popups. It carries out that review using the connected Poptin account. Changes such as pausing or deleting a popup belong to the plugin's other skill, `manage-poptin-popups`.